**When a no-thinking workload starts thinking**

A pipeline tuned for responses with no reasoning faces new conditions on Claude Fable 5.2, where adaptive thinking is always on. Its `max_tokens` value now has to accommodate thinking along with the answer and deserves another look. Its parser should find blocks by `type` instead of by position. Lowering the effort level is how it limits token spend. All of this applies to code that called Claude Opus 5 with `thinking: {type: "disabled"}`, a setting that must be dropped because Claude Fable 5.2 rejects it with a 400 error.